**Q: Refused turn on a message thread. Can I still use that response's `id` as `previous_message_id`?**

Don't. When a response on a Messages API message thread (beta, header `message-threads-2026-08-12`) ends with `stop_reason: "refusal"`, the thread should not be continued. A thread is append-only, so later requests can't edit away the turn that led to the refusal.

Build the next request from your own copy of the conversation. Leave out or rephrase the turn that caused the refusal, and send the result with `system` and `tools` as a new thread:

```json
"thread": {"type": "create"}
```

The SDK's thread helper already does this after a refusal, so the manual step applies to loops you write yourself.